Watching `updated_at` can miss an edit to a project's tags, because that timestamp in Anthropic's Compliance API might stay the same when a tag changes. Claude Enterprise organizations that are eligible for tags can track such edits in the Activity Feed. What the feed provides is limited to the IDs of the changed tag keys, with neither the key text nor the values. The activity to read is `claude_project_tags_updated`.